**My Claude agent runs on Amazon Bedrock through Managed Agents. How do I give it MCP tools or a way to search the web, and what decides whether it's allowed to use them?**

In the Claude Managed Agents beta on Amazon Bedrock, MCP tools reach agents through Amazon Bedrock AgentCore Gateway. Among the tools offered that way is AWS's Web Search Tool, which AWS describes on its "Add tools and skills" page. That route matters for your search need, because the agent toolset's own web search and web fetch are not available on Bedrock.

Access to gateway tools has two controls. One is the IAM role that the session runs as, and the other is the gateway's own authorization. If a tool is out of reach, look at both.